An engineering manager is weighing a quarter-long project to work around a weakness in the model behind his company's analytics agent. Is it worth building? Anthropic's data team, writing in June 2026 about self-service analytics with Claude, notes that AI models are progressing at a rapid pace. It says it often sees companies build a significant amount of infrastructure for current model shortfalls that become moot once those models improve. In the team's view, knowing where models fall short and waiting for improvements to fill the gap has significantly less overhead. It adds a condition: waiting may not fit a company's risk tolerance. The question the team suggests asking is how important a correct answer is today versus in the future, and the manager's decision depends on that answer.